Moving the sandbox of a Claude Managed Agents (beta) agent onto your own machines relocates its bash and file tool calls, which your worker program carries out there. Looking things up online and retrieving pages do not move with them. Anthropic's side continues to run those operations outside the sandbox under either environment type, through the web search and web fetch tools.